Thousands of transcribed family letters sit in a genealogy app for macOS 27. The developer currently guesses each letter's size by dividing its character count by a fixed number, and dreams of handing Claude the whole archive as one job to collect later.

The Claude Platform features that match are token counting, for measuring a prompt, and batch processing, for submitting many requests together. Neither is offered by Claude for Foundation Models, the beta Swift package that the app uses. The package carries only the capabilities that Apple's Foundation Models provider protocol can express, and the protocol has no representation for these two.

Inside the app, each letter goes through a `LanguageModelSession` call such as `respond(to:)`. A loop over many letters can hit rate limits: HTTP 429 and HTTP 529 errors surface as `LanguageModelError` case `.rateLimited`, which the app can catch in order to queue the request.